The `Paste code here` prompt in Claude Code's login flow lets you finish an OAuth (browser-based) sign-in from WSL2, SSH, or a container. Use it when no browser opens, or when the browser signs you in and then shows a connection error for a `localhost` address. The terminal displays a separate login URL above this prompt. Press `c` at the interactive login prompt to copy it, or copy the URL that `claude auth login` prints. Open it in a browser on your local machine, sign in, and paste the code that the browser shows at the prompt.